Mem's integration with Claude, listed in the Claude Marketplace, includes eight tools for working with notes in the Mem AI notebook. They are `list_notes`, `create_note`, `search_notes`, `get_note`, `update_note`, `trash_note`, `restore_note`, and `delete_note`. Trashing, restoring and deleting a note each have their own tool in this set.